**Worked Example: Checking a Finished Thesis Plan**

Suppose a graduate student has just worked through the scientific-problem-selection skill, part of the bio-research plugin in Anthropic's knowledge-work-plugins GitHub repository, to settle on a thesis project. The skill is a conversational framework for choosing research problems, and it names graduate students as its primary audience. The student wants to know whether the planning produced what it should.

**Step 1: Pick the horizon.** The skill groups its expected outcomes as immediate, 6-month and 2-year. Because the student has only just completed the workflow, the immediate group applies.

**Step 2: Turn the five immediate outcomes into questions.**

- Clear project vision: is it plain what the project is meant to do?
- Honest risk assessment: have the risks been stated candidly?
- Contingency plans: do fallback plans exist?
- Communication materials ready: are they prepared for use?
- Confidence in problem choice: does the student believe this is the problem to work on?

In this example the student answers yes to four questions but finds that the contingency plans were never written down. One of the five expected immediate outcomes is therefore still missing.

**Step 3: Keep the long measure in view.** Satisfying all five items does not settle the final question. The skill names "time well-spent" as the ultimate measure, and it lists that item under the 2-year horizon.

**Step 4: Cite the framework.** If the student wants to show a committee where the approach comes from, the skill's foundational reference is the 2024 paper by M.A. Fischbach and C.T. Walsh, "Problem choice and decision trees in science and engineering," in *Cell*, volume 187, pages 1828-1833.